**Our LLM gateway replaces response IDs with its own trace IDs. Does the Claude Office add-in care?**

Yes, if the gateway uses this setting:

```
gateway_api_format: anthropic
```

In that format, the add-in reads the `id` in the gateway's response to tell where requests are being routed. The gateway must therefore pass the provider's response ID through unchanged, so turn off the rewrite for this traffic.

The detection matters because two features depend on it. Web search is offered on gateways detected as routing to Google Cloud Vertex AI, Microsoft Foundry, or the Anthropic API, and code execution on gateways detected as routing to Foundry or the Anthropic API, in both cases where the provider allows it.